**`gcloud kms keys describe` for the CMEK resource name**

`gcloud kms keys describe` with `--format="value(name)"` prints a Google Cloud KMS key's full resource name, the value required to add the key in Claude for customer-managed encryption keys (CMEK).

```bash
gcloud kms keys describe <your-key-name> \
  --project=<your-project-id> \
  --location=<region> \
  --keyring=<your-keyring-name> \
  --format="value(name)"
```

The name has the form `projects/<your-project-id>/locations/<region>/keyRings/<your-keyring-name>/cryptoKeys/<your-key-name>`. In the Google Cloud console, **Copy resource name** in the key's **Actions** menu supplies the same value.